Thinking blocks from earlier assistant turns have no single fate on the Claude API. The model decides the default: some models keep those blocks in the context window, where they count like other input tokens, while others have them stripped from the history automatically. Neither default is fixed. Thinking block clearing overrides it in either direction.